**I keep piles of messy notes, plus a few tables I'm forever editing in Superhuman Docs. If I hook it up to Claude, what could I actually get done?**

The Claude marketplace listing for the Superhuman Docs plugin names four uses. You can create new docs and tables from simple descriptions. Rough notes like yours can be turned into polished, shareable write-ups. Existing tables and charts can be updated without leaving the conversation with Claude, which addresses the constant editing you describe. Finally, you can search your content directly from Claude instead of digging through your workspace. These four capabilities are the listing's own description of what the plugin offers.